A Google Cloud project is the starting point for API calls to Claude Models on Google Cloud (Anthropic managed). The project needs an active subscription and an Anthropic organization whose setup is complete. You also need two values at hand: the project ID and a workspace ID, which starts with `wrkspc_`. For local development, the gcloud CLI must be installed. These items come in addition to an authorized calling identity, meaning one that has `roles/claude.user` on the project and Application Default Credentials.